Claude's Managed Agents API has one status and one model coverage wherever it is supported. The status is Beta and the coverage is all models. Both values hold on the Claude API, on Amazon Bedrock, on Claude Platform on AWS, and on Claude Models on Google Cloud (Anthropic managed). Matching status and coverage do not mean identical behavior: on Amazon Bedrock, some aspects of defining an agent work differently.